An Artifact in Claude Code publishes output from a session as a web page that is private and interactive. Use it for output you want to see or share visually instead of as text in the terminal. An incident timeline is one example: the page updates as Claude carries on with the investigation.